# Worked Example: Counting Tokens, Then Streaming Structured Output in Ruby

A command-line script should ask Claude for a short list of famous numbers, count the request's tokens beforehand, display the reply as it is generated, and finish with Ruby objects. The Anthropic Ruby SDK handles this with structured outputs, which hold the reply to a JSON schema given in `output_config`. Throughout, `anthropic` is an `Anthropic::Client`.

The shape comes first. Subclasses of `Anthropic::BaseModel` mark each field as `required` or `optional`. `doc:` describes one field, while `doc` on a line of its own describes the class. `Anthropic::ArrayOf[FamousNumber]` nests one model inside another as a list, limited here to between 3 and 5 items by `min_length` and `max_length`.

```ruby
class FamousNumber < Anthropic::BaseModel
  required :value, Float
  optional :reason, String, doc: "why is this number mathematically significant?"
end

class Output < Anthropic::BaseModel
  doc "some famous numbers"

  required :numbers, Anthropic::ArrayOf[FamousNumber], min_length: 3, max_length: 5
end
```

Next is the count. `count_tokens` accepts `output_config` too, so the script passes the format it is about to use.

```ruby
result = anthropic.messages.count_tokens(
  model: "claude-sonnet-5-6",
  messages: [{role: "user", content: "give me some famous numbers"}],
  output_config: {format: Output}
)
```

The streaming request carries the same `output_config`.

```ruby
stream = anthropic.messages.stream(
  model: "claude-sonnet-5-6",
  max_tokens: 1024,
  messages: [{role: "user", content: "give me some famous numbers"}],
  output_config: {format: Output}
)

stream.text.each { |text| print(text) }

stream.accumulated_message.parsed_output
# => #<Output numbers=[...]>
```

The loop prints raw text piece by piece. Parsed output is not ready until the stream completes, which is why the script reads it last, from the accumulated message.